**Which issuer signs a GKE pod's token for the Claude API?**

Pods on Google Kubernetes Engine (GKE) have two routes into Workload Identity Federation (WIF), the mechanism that exchanges a workload's identity token for a short-lived Claude API access token. The routes differ in who issues the token.

**Route A: Google as issuer.** GKE Workload Identity is enabled on the cluster, and the pod's Kubernetes `ServiceAccount` carries an annotation that binds it to a Google service account:

```yaml
annotations:
  iam.gke.io/gcp-service-account: inference-worker@my-project.iam.gserviceaccount.com
```

The GKE metadata server then hands out a Google-signed token whose issuer, `email` claim and fetch URL match those on Cloud Run and Compute Engine. Its issuer is `https://accounts.google.com`, which Anthropic validates through standard OpenID Connect (OIDC) discovery without extra Google Cloud configuration. Requested with `format=full`, the token adds `google.compute_engine.project_id`, `google.compute_engine.zone` and `google.compute_engine.instance_name`, and a federation rule's `condition` matcher can test these claims to limit access to one cluster or node pool.

**Route B: the cluster as issuer.** Binding to a Google service account is optional. A pod can use a projected `serviceAccountToken` volume and the cluster's own OIDC issuer:

```text
https://container.googleapis.com/v1/projects/PROJECT/locations/REGION/clusters/CLUSTER
```

This issuer is specific to the cluster and replaces `accounts.google.com`, and the setup follows the Kubernetes WIF pattern.

**Choosing.** Route A suits a team that wants GKE configured on the Anthropic side exactly like its other Google Cloud workloads. Route B suits a team that prefers not to bind Kubernetes service accounts to Google service accounts.